**Q: Coming from API keys, I figured an App Attest token is the same thing under another name: lasts indefinitely, opens the whole Claude API. Have I got that right?**

No, the token is much narrower. App Attest authenticates iOS and macOS apps that call the Claude API from the device, and the access token that Anthropic issues to each device has three limits. It is scoped to your workspace. It expires after 1 hour. And it permits just two operations, sending messages and counting tokens, so nothing else in the Claude API is reachable with it.

Expiry needs no work from you: the Claude for Foundation Models Swift package (beta, OS 27 betas required) requests new tokens as the old ones run out.